Aisha is a product designer who occasionally tweaks the code behind her team's prototype. Her colleagues keep recommending an AI coding assistant that they run from a black window full of typed commands, and she would much prefer a regular app.

She can use Claude Code without a terminal. The Claude desktop app includes Claude Code in its Code tab. The condition is the plan: the Code tab offers it on Pro, Max, Ultra, Team or Enterprise. Aisha's company is on the Team plan, so she qualifies. She opens the Claude desktop app and selects the Code tab.

One exception is worth knowing. Tutorials built around the `claude` command, such as the later lessons of the Claude Academy course on building with the Claude API, call for installing Claude Code in the terminal to follow along.